**My teammate is in our claude.ai organization and signed in, yet my shared Claude Code cloud session won't load for her. The session works on a private GitHub repo. Is that related?**

Very possibly. When a Claude Code share link requires repository access, it won't open for a recipient whose GitHub account can't read the repository. Ask her to connect a GitHub account that can read it.

On Enterprise and Team plans, recipients of a shared cloud session need access to each of its private repositories through their connected GitHub account. On Max, Ultra, and Pro plans, the requirement applies when the sharer turns on **Require repository access to view your shared sessions**, which is off by default.